# Code review: a shell script that lists memory versions on Amazon Bedrock

The script under review calls List Memory Versions, a beta Claude API endpoint on Amazon Bedrock that returns the change history of a memory store. Its author wants to print the text of each version. The submitted draft:

```bash
curl https://bedrock.$AWS_REGION.amazonaws.com/anthropic/v1/memory_stores/$MEMORY_STORE_ID/memory_versions \
    --user "$AWS_ACCESS_KEY_ID:$AWS_SECRET_ACCESS_KEY"
```

**Comment 1: signing.** Anthropic's example request authenticates with AWS Signature Version 4 (SigV4). It pairs the `--user "$AWS_ACCESS_KEY_ID:$AWS_SECRET_ACCESS_KEY"` credentials with `--aws-sigv4 "aws:amz:$AWS_REGION:bedrock"`. The draft has the credentials but lacks the signing flag.

**Comment 2: session token.** Next to the SigV4 key pair, the example sends the AWS session token as a header, `x-amz-security-token: $AWS_SESSION_TOKEN`. Please add it.

**Comment 3: Anthropic headers.** Both headers are optional on this endpoint, but the example sends `anthropic-version: 2026-10-21` and `anthropic-beta: managed-agents-2026-04-01`. Matching it keeps the values explicit.

After these three comments, the command matches the example:

```bash
curl https://bedrock.$AWS_REGION.amazonaws.com/anthropic/v1/memory_stores/$MEMORY_STORE_ID/memory_versions \
    -H 'anthropic-version: 2026-10-21' \
    -H 'anthropic-beta: managed-agents-2026-04-01' \
    --aws-sigv4 "aws:amz:$AWS_REGION:bedrock" \
    --user "$AWS_ACCESS_KEY_ID:$AWS_SECRET_ACCESS_KEY" \
    -H "x-amz-security-token: $AWS_SESSION_TOKEN"
```

**Comment 4: no text will print yet.** This command omits the `view` query parameter, so the list falls back to `view=basic` and each version arrives with `content: null`. In the example response, `content_sha256` and `content_size_bytes` are populated anyway. Printing the text needs `view=full`, which caps a page at 20 versions, and even then deleted or redacted versions have `null` content.